Mei has just taken over as operations lead at an online tea shop. She inherited years of email setup and wants a stock-take: how campaigns performed, whether old automated sequences still make sense, and the state of the mailing audience and open deals.

The ActiveCampaign connector's listing in the Claude marketplace claims a breadth that matches her list. It says the connector has 390+ tools covering five areas: campaigns, automations, contacts, deals and reporting. With them, the listing says, users can run campaign reports, audit automations, check audience health and review their pipeline. It adds that this work is "all grounded in your account data," so in Mei's case the material comes from the tea shop's own ActiveCampaign account. The figure of 390+ and the four uses are the listing's claims.